A game studio's tools engineer, Aiko, just shipped a plugin release that supports only recent versions of Claude Code. Some artists at the studio run an older Claude Code, and she was about to email them a zipped copy of the previous release.

Her marketplace can serve them directly. A plugin's `engines` range states which Claude Code versions a release supports. To keep serving users whose Claude Code version is outside the newest release's range, Aiko tags an earlier release that does support their version, using `claude plugin tag --push`.

Those users can then get the earlier release in two situations: when they install from her marketplace, or when they update from a lower version of the plugin. The artists need Claude Code v2.1.323 or later for this to work.